**Q: Which CRMs can Lusha's Claude plugin push to, and what if Lusha has no record for someone?**

Lusha's Claude marketplace listing names five destinations: Salesforce, HubSpot, Zoho, Pipedrive and SalesLoft. In CRM enrichment, the Lusha plugin for Claude fills in missing emails, phone numbers and firmographics (descriptive data about a company), and the enriched records are then pushed to one of those systems. When Lusha has no match of its own, waterfall enrichment adds other sources to the lookup. The push concerns record data; Lusha does not send messages or add anyone to sequences.